When a design agency finishes a project, its cleanup script empties both repository lists for the project's Slack assistant and marks the job done. Later, a disconnected GitHub organization is reconnected and its repositories are listed again.

A Claude Tag Bundle can hold access that reads through the Claude Tag API (beta, available only to Claude Enterprise organizations) leave out. Examples are personal account repositories, disconnected GitHub organizations, and repositories the GitHub App stopped reaching. Such access stays in the Bundle even after Update Bundle Repositories clears both lists, so the cleanup needs a step in claude.ai to change it.

One exception exists. Adding `owner/*`, the entry for every repository the GitHub App reaches in a GitHub organization, drops access to the repositories that the App stopped reaching in that organization.